Fewer stockouts, less excess inventory, more accurate forecasts and better margins from selling more goods at full price are the benefits Anthropic attributes to one retail AI pilot, along with category managers trading manual number-crunching for strategic assortment decisions. Teams can gain confidence in it because it may begin in just one category or region, its output can be checked against historical performance, and existing forecasting processes are augmented instead of replaced. The pilot is demand forecasting and inventory optimization, as presented in Anthropic's Enterprise AI Transformation Guide for Retail.